# Position in the request path

A request may pass through a client, a proxy, a limiter and a dependency, and what an investigator observes depends on where along that path the observation is made. The checklist for the `incident-investigate` skill, in Anthropic's claude-tag-oncall plugin, describes three traps of this kind.

**Counts change with depth.** A retrying client converts one failed user action into several failed calls further in. Error counts from an inner layer therefore exaggerate user impact, although they correctly describe load on the dependency; impact on users is read at the outermost layer. The distortion reverses once a limiter, shedder or breaker trips, because only admitted traffic is visible behind it. The rejected/dropped counter, or attempts recorded on the client side, reveal what was actually asked for.

**Identity changes at each hop.** Sometimes a permission error "can't be happening" because the caller clearly holds the access. The receiver, however, sees the identity of the last hop, such as a proxy or a forwarding service account, and not that of the originator. The receiver's own log shows which principal arrived, and it should be read before any grant is changed.

**Tests prove only where they enter.** An end-to-end check that injects its input downstream of the failing component never exercises that component, however green its results. Before accepting that a fix is "verified", the investigator asks where the check joins the pipeline, then confirms the fix through the same door that real traffic uses.